A podcast-summarizing job runs on two hosts. One delivers the identity provider's signed token as a file, and the other injects it as an environment variable. The developer maintains two nearly identical Anthropic settings files that differ only in where the token comes from.

One Workload Identity Federation profile can serve both. Such a profile is a named configuration file that tells the Anthropic SDK how to exchange the provider's JWT for an Anthropic token. If it omits `authentication.identity_token`, the SDK falls back to `ANTHROPIC_IDENTITY_TOKEN_FILE` or `ANTHROPIC_IDENTITY_TOKEN` from the environment.

She trims the block to this:

```json
"authentication": {
  "type": "oidc_federation",
  "federation_rule_id": "fdrl_...",
  "service_account_id": "svac_..."
}
```

The first host sets `ANTHROPIC_IDENTITY_TOKEN_FILE` to the file's path. The second sets `ANTHROPIC_IDENTITY_TOKEN` to the literal JWT string.